Priya, in her first year of teaching fourth grade, has three ability groups for a division lesson. She wants pages she can photocopy and hand out without first covering up notes meant for herself, and one place to read how the whole class period runs.

Rule R1, on output structure, in the math reference of Anthropic's `k12-lesson-differentiation` skill asks for that arrangement: "1 cohesive teacher-facing differentiation plan + 3 pure student-ready worksheets. NEVER 3 hybrid per-level lesson plans." The teacher plan covers all levels in one document, and the worksheets are student-only. The reference names the alternative, three per-level documents that each mix teacher notes and student problems, as a specific failure mode. Under R1, Priya should receive four documents: one plan for her and one worksheet each for the below, at and above levels.